**Code Review: A Python Lookup of Locations Where Claude Is Accessible**

A volunteer coordinator wrote a plain Python table to flag which partner offices are in Claude's supported locations.

```python
CLAUDE_LOCATIONS = {
    "central_america": {"Costa Rica", "Guatemala", "Panama"},
    "south_america": {
        "Argentina", "Bolivia", "Brazil", "Chile", "Colombia",
        "Ecuador", "Paraguay", "Peru", "Uruguay",
    },
    "southern_africa": {
        "Angola", "Botswana", "Malawi", "Mozambique",
        "Namibia", "South Africa", "Zambia", "Zimbabwe",
    },
}

def has_claude_access(country):
    return any(country in names for names in CLAUDE_LOCATIONS.values())
```

**Finding 1: Central America is half complete.** Claude can be accessed in six Central American countries, and the set holds three. Belize, El Salvador and Honduras belong beside Costa Rica, Guatemala and Panama.

**Finding 2: South America lacks two entries.** The nine names present are correct, but Guyana and Suriname are supported as well, which brings the total to eleven.

**Finding 3: Southern Africa omits Eswatini and Lesotho.** Adding them to the eight countries already there gives the full ten.

With the current data, `has_claude_access("Honduras")` returns `False`, although people in Honduras can access Claude. These additions fix the gaps:

```python
CLAUDE_LOCATIONS["central_america"] |= {"Belize", "El Salvador", "Honduras"}
CLAUDE_LOCATIONS["south_america"] |= {"Guyana", "Suriname"}
CLAUDE_LOCATIONS["southern_africa"] |= {"Eswatini", "Lesotho"}
```

**Finding 4: the table covers only three regions.** A `False` result for a country elsewhere means that the table lacks it, not that Claude is unavailable there. The function's callers should pass only Central American, South American or Southern African countries until other regions are added.